**Updating the code that builds computer use results**

The function that packages a desktop action's outcome for Claude needs two checks after a computer use upgrade. One concerns content: confirm that it emits nothing but `text` and `image` blocks, because no other type is allowed in these results. The other concerns labeling: confirm that it marks the result with the toolset whose member tool, such as `zoom` or `type`, it is answering. For `computer_toolset_20260801` on the Claude API, that label goes on each such `tool_result` and reads:

```json
"toolset_name": "computer"
```